A developer at an insurance firm has a form in which agents draft claim summaries while working in Zoom Contact Center. Agents often juggle two callers. She needs to decide where each half-written summary lives, what to show when the agent flips between callers, and when to throw a draft away.

The later steps of the recommended pattern in the Zoom plugin's guide "Contact Center App Lifecycle and Context Switching" (Anthropic's knowledge-work-plugins repository) address each question. Drafts and workflow state are stored by `engagementId`, so every engagement has its own entry. On a context switch, the app loads the target engagement's state. When an engagement reaches its end state, the app finalizes or clears that engagement's data.

The guide recommends engagement-scoped state because the app instance may stay alive across switches, and it says global state leads to data corruption and agent frustration.